tiny is a component included in the Tiniest Cloud plugin for Claude, which is listed in the marketplace on claude.com. Its job is building apps, websites, dashboards and reports and deploying them to Tiniest Cloud. According to tiny's description, Tiniest Cloud gives each deployed project sign-in, per-user storage, backend functions and an LLM (a large language model), and does so with no keys or configuration.